Looking up product information and inventory with AI, working alongside chatbots on routine inquiries, producing on-brand content, and knowing when technology enhances versus replaces human judgment are the skills that make AI a daily tool in retail work. Anthropic recommends them for store associates, customer service reps and content creators. These roles make up the frontline teams, one of the audiences given a learning journey in Anthropic's Enterprise AI Transformation Guide for Retail.